Handing a gateway's address over to an authorization server in Claude Tag takes two removals, in order. First the gateway's connection is deleted from its bundle. Then, on the **Federated agent access** page, the admin clicks **Remove** in that gateway's row of the **Gateways** table. While the gateway is connected in a bundle, its address can't be used as a server's token endpoint or **Issuer URL**, and the **Connect an authorization server** dialog answers with a message beginning "That address is already connected as a gateway."